The Amazon Ads by Markifact plugin, found in the Claude marketplace, includes reporting among its functions. Its listing states that Markifact's Amazon Ads MCP runs two kinds of report: ACoS reports and search term reports. These are the two report types that the listing names, and they sit beside the MCP's other stated jobs of building campaigns and managing budgets, bids, keywords and targets.